Await `runner.generateToolResponse()` when `message.stop_reason` is `"tool_use"` to get a turn's tool results from the Claude TypeScript SDK's beta tool runner before Claude sees them. Confirm that a result exists and that its `content` isn't a string, then scan the blocks. The `runner` below comes from `client.beta.messages.toolRunner(...)`.

```typescript
for await (const message of runner) {
  const toolResultMessage =
    message.stop_reason === "tool_use" ? await runner.generateToolResponse() : null;

  if (toolResultMessage && typeof toolResultMessage.content !== "string") {
    for (const block of toolResultMessage.content) {
      if (block.type === "tool_result" && block.is_error) {
        throw new Error(`Tool failed: ${JSON.stringify(block.content)}`);
      }
    }
  }
}
```

Throwing stops the loop. Calling `console.error` in its place lets the run continue, and Claude handles the error.